Which role is needed to onboard a customer to Enterprise Frontier Safeguards (EFS) depends on the route. In the Claude Console, an Organization Admin does the marking. For onboarding calls, the Developer role or a higher one is required, on a credential from the organization that carries the customers' traffic. Either route assumes one more prerequisite, which is an organization that is already set up to offer EFS.